`/sp-fix-listing` is a slash command in the Amazon Selling Partner plugin, a beta plugin on the Claude marketplace that connects a seller's Amazon Seller Central account to Claude. According to the plugin's page, the command finds the seller's suppressed or inactive listings and fixes them. The fixes are made with the seller's approval.